Two settings in a Docker Compose `.env` can need different handling during an upgrade of an MCP tunnel in Claude Enterprise. One that points at an image you just rebuilt and pinned is left alone, while one that points at anything else receives the digest of the new release. Rebuilds arise when a forward proxy's certificate authority (CA) was added to the images, since those have to be built again on the new release with their fresh digests pinned. The settings in question are `TUNNEL_CLIENT_IMAGE` and `PROXY_IMAGE`.